**How can I avoid repeat approval prompts without granting blanket permission?**

*Our reviewer keeps approving the same script on the same page in our Claude browser agent (Python SDK).*

In the beta browser toolset's `confirm` callable, pass members other than `javascript_exec` and `file_upload` automatically, and remember approvals by member name, page URL and escaped input. A yes then covers only that exact input on that page. With no tab URL, or a scheme other than `http` or `https`, there's no web origin, so ask each time. `ask_user()` is your own prompt function.

```python
import json
from urllib.parse import urlsplit

from anthropic.tools.browser import BetaConfirmContext

GATED = {"javascript_exec", "file_upload"}

def shown(value: object) -> str:
    return json.dumps(value, ensure_ascii=True, indent=2)

def make_confirm():
    granted: set[tuple[str, str, str]] = set()

    def confirm(context: BetaConfirmContext) -> bool:
        name = context.member
        if name not in GATED:
            return True
        detail = shown(context.input.to_dict())
        page = context.tab_url
        where = shown(page) if page else "a tab with no URL"
        question = f"Allow {name} on {where}?\n{detail}"
        if page is None or urlsplit(page).scheme not in ("http", "https"):
            return ask_user(question)
        key = (name, page, detail)
        if key not in granted and ask_user(question):
            granted.add(key)
        return key in granted

    return confirm
```